To let an agent hand work to other agents in Claude Managed Agents (beta), edit the agent's own definition and add a block named `multiagent` that carries a `type`, such as `{"multiagent": {"type": "multiagent_20261001"}}`. Check the platform first. A deployment on Amazon Bedrock has no access to `multiagent_20261001` or to advisor models (models consulted for guidance mid-turn), and its `multiagent` block must use the `coordinator` type.